`.ipynb` notebooks inside the scope of an upgrade are edited along with other code when the `anthropic` Python SDK moves from 0.x to 1.x. A notebook is a JSON file, so text searches match inside the JSON cell sources. Those source strings are what gets changed, including any `%pip install` line. The file has to remain valid JSON after the edit.